A library's reference chatbot sometimes writes a sentence to the patron and also asks to search the catalogue in the same reply. Daniel, who maintains it, needs to tell Claude's words apart from its request to run a tool, and he has been considering matching on keywords.

The Messages API already separates them. A response is made of content blocks, called blocks for short. There is one block for each stretch of Claude's text and one block for each tool call, and a tool call's block has the type `tool_use`. In a streamed response, the block's type appears in the event that opens it:

```text
{"type": "content_block_start", "index": 0,
 "content_block": {"type": "tool_use", "id": "toolu_01",
                   "name": "lookup_project_status", "input": {}}}
```

Daniel can check whether a block's type is `tool_use` to identify a tool call, with no keyword matching needed.